**Three conditions before restarting MCP tunnel pods on Helm**

Three things must be true before you restart a Claude Enterprise MCP tunnel's pods in a domain or ID correction: setup has passed, no rollout is still going, and `kubectl -n mcp-tunnel get pods -l app.kubernetes.io/component=gateway` shows no pod as `Terminating`. This concerns Helm installs with a server certificate that setup issues, and research preview tunnels only from release 3.0.0. The restart is still needed after the upgrade, which may leave the existing pods in place. Under the default install name, the command is:

```bash
kubectl -n mcp-tunnel rollout restart deployment/mcp-tunnel
```